**Questions and Answers on Building and Deploying Claude Skills**

These answers draw on Anthropic's November 19, 2025 guide to creating Skills, which are custom instructions for Claude written in a SKILL.md file.

*When is a skill worth building?*
The guide discourages speculative skills. It says a skill makes sense if the author has done the task at least five times and will do it at least ten more times.

*Who can add a custom skill in Claude.ai?*
Custom skills are added in Settings and need a Pro, Max, Ultra, Team or Enterprise plan with code execution enabled.

*Can an admin manage those skills for a whole organization?*
According to the guide, no. Skills uploaded in Claude.ai belong to the individual user, are not shared organization-wide, and cannot be centrally managed by admins.

*How is a skill uploaded on the Claude Developer Platform?*
The developer sends a POST request to `https://api.anthropic.com/v1/skills`, part of the Skills API. The guide's example sets the headers `x-api-key`, `anthropic-version: 2023-06-01` and the required beta header `anthropic-beta: skills-2025-10-02`. It also sends two form fields, `display_title=My Skill Name` and `files[]=@my-skill/SKILL.md;filename=my-skill/SKILL.md`.

*What is a triggering test?*
It checks that a skill activates when expected and stays inactive when irrelevant. The guide suggests trying explicit requests that name the skill as well as natural requests that do not.

*What do functional tests cover?*
They ask whether multiple runs with similar inputs produce comparable results, whether someone unfamiliar with the domain can use the skill successfully, and whether the documented examples match actual behavior.